The Claude Security plugin in Claude Code draws on the user's usage whenever it runs a scan. Anthropic's changelog entry of Jul 22, 2026, which announced the beta plugin for finding and verifying vulnerabilities, puts it this way: "Each scan counts toward your usage." The plugin can scan a whole codebase or only changes not yet committed.